A team moves a Claude API integration to a model that does not support forced tool use. Its requests set the `tool_choice` type to `any` to obtain a single required call, and they now fail with a 400 error. Switching to type `tool` would fail the same way. The workable substitute allows one call or none per response instead of exactly one, so the code must also accept a plain text reply. The replacement changes the type to `auto` and sets `disable_parallel_tool_use` to `true`:

```json
{"type": "auto", "disable_parallel_tool_use": true}
```